`Could not load Google Cloud credentials` is a Claude Code error seen with Claude Models on Google Cloud (Anthropic managed). Resolve it by creating Application Default Credentials again. With a Google account, run this command and sign in with the account that has `roles/claude.user`:

```bash
gcloud auth application-default login
```

Unset `GOOGLE_APPLICATION_CREDENTIALS` in that case, since Claude Code ignores the saved credentials while the variable is set. With a service account key file, set `GOOGLE_APPLICATION_CREDENTIALS` to the path of a new key instead.